The Marketing plugin for Claude includes eight skills: brand-review, campaign-plan, competitive-brief, content-creation, draft-content, email-sequence, performance-report and seo-audit. Two of them, content-creation and draft-content, draft marketing content. The other six review content against a brand voice, generate campaign briefs, compare competitors, design email sequences, build performance reports and audit search engine optimization (SEO).